**Reading a parent channel's identifier from `sources.enabled`**

The parent channel is one of the settings levels that the `enabled` setting (whether Claude is on) can be traced to in `anthropic_beta_claude_tag_slack_workspaces`, a data source of the public beta Anthropic Terraform provider. Its identifier is a String with the prefix `slch_`. The field has the same name as the ordinary channel field, `slack_channel_id`, but it sits inside the attribute `items.sources.enabled.slack_parent_channel`.

```
items.sources.enabled.slack_channel.slack_channel_id          # the channel
items.sources.enabled.slack_parent_channel.slack_channel_id   # the parent channel
```